A published date by itself is not enough to put a policy gap in an Overdue bucket if nobody has confirmed that the rule is in force. To prevent that routing, Claude sets `status_verified: false` on any gap arising from a rule of unverified status when it hands the gap to the `gap-surfacer` skill. The instruction comes from policy-diff, the skill in Anthropic's regulatory-legal plugin (claude-for-legal repository) that compares regulatory changes with indexed policies.